# Ending a run in Claude Managed Agents: archive and delete

A run in Claude Managed Agents involves three resources. An agent is a reusable configuration (model, system prompt, tools), an environment is a container template, and a session binds the two for one self-contained run. Each of the three can be archived, which is how you mark it as finished.

Archiving has three effects. Any live container is torn down, the resource no longer counts against your workspace quotas, and it drops out of default list views. What archiving leaves in place matters just as much: the record, its configuration and its event history all remain for audit, and anyone who has the ID can still retrieve the resource later.

Removing a record entirely is a different operation. Most resources, though not necessarily all, expose a separate `delete` endpoint for that purpose. At the end of a run, archive is almost always the one you want.

In the Python SDK, where these resources live under `client.beta`, a full cleanup looks like this:

```python
from utilities import wait_for_idle_status

wait_for_idle_status(client, session.id)
client.beta.sessions.archive(session.id)
client.beta.environments.archive(env.id)
client.beta.agents.archive(agent.id)
```

The first call is a helper from the Claude Cookbook's `utilities.py`. It comes before the archive calls because of a short race. After an event stream has yielded `session.status_idle`, the `status` field on the session record can still read `running` for a moment, and archiving the session in that window returns a 400. The helper polls `sessions.retrieve` until the field settles, so code that streams and then archives immediately needs it.